**Starting with an SDK install to reach Claude through Agent Platform**

To call Claude through Agent Platform prediction endpoints, with usage billed by Google Cloud and rate limits managed by Google Cloud, a developer first installs the Anthropic SDK for their language. Sending an initial request follows the installation. That sequence belongs to Claude Models on Google Cloud (Google managed), where Google runs the models and lists them in Model Garden. By comparison, onboarding for the Anthropic managed offering, where Anthropic operates the Claude API, opens with account setup.